**Pointing sandboxed Windows tools at the user's config**

A sandboxed process on Windows has its own profile, so npm, git, pip, Maven, rustup and cargo do not look in the real user's profile unprompted. Variables redirect them: `NPM_CONFIG_USERCONFIG`, `PIP_CONFIG_FILE`, `MAVEN_ARGS`, `RUSTUP_HOME`, `CARGO_HOME`, and, for git 2.32+, `GIT_CONFIG_GLOBAL`, which stands in for both global files and is left out if the user set it. The caller chooses which to pass with the command, since the library sets none. The Anthropic Sandbox Runtime (srt, Windows alpha) supplies them, for files that exist, through this call:

```js
windowsProfileReadEnv(getWindowsProfileReadStatus({ srtWin }), yourEnv)
```